A game studio's tools programmer looks after a mixed repository. Some folders hold ordinary Python code, others hold files ending in `.pyi`, and still others contain code in different languages. Before recommending a type-checking setup for Claude Code to his team, he has to know which of those files it would cover.

For the pyright-lsp plugin, the answer is a list of two extensions: `.py` and `.pyi`. The plugin is a Python language server (Pyright) for Claude Code that provides static type checking, meaning a check of types without running the code, along with code intelligence. It is published in Anthropic's `anthropics/claude-plugins-official` repository on GitHub.

He can therefore tell the team that both their `.py` files and their `.pyi` files are supported. No other extension appears on the plugin's supported list.